During a refactor, a developer writes out a thinking setting explicitly in each Claude API request, using the value that was already the default. Prompt cache hits continue for tools, system prompt and messages, because a value set to its default counts the same as an unchanged request. One more thinking edit is equally safe for all three cached parts: choosing a different value for the thinking `display` setting.